**Q: What does the Vanta plugin for Claude actually connect to?**

It links Claude to Vanta's security and compliance platform, and the connection runs through the Vanta MCP server. The plugin is listed in the Claude plugin marketplace on claude.com. Once it is installed, a Claude session can work with your Vanta compliance tests: listing the ones that fail, pulling remediation context for a given test, and changing code to fix it. The Vanta MCP server is what links Claude to the platform, and the plugin adds two skills at the start, List Tests and Fix Test.